# A metrics-review session, step by step

The metrics-review skill of the Product Management plugin, published in Anthropic's anthropics/knowledge-work-plugins repository, sets out five steps for Claude.

**Step 1: Gather metrics data.** The path depends on whether a product analytics tool, written in the skill as the placeholder `~~product analytics`, is connected. If it is, Claude is to pull key product metrics for the relevant period, fetch comparisons with the previous period, the same period last year and targets, and pull segment breakdowns where available. If it is not, the user supplies the values by pasting a table, sharing a screenshot or describing them, and adds comparison data and context on recent launches, incidents or seasonality.

**Step 2: Organize the metrics.** The figures are arranged in a metrics hierarchy.

**Step 3: Analyze trends.** Besides examining each key metric alone, Claude is to look for correlations. Three questions guide that search: do two metrics change together, do leading indicators predict what lagging metrics will do, and does a segment breakdown reveal that an overall trend comes from a particular cohort?

**Step 4: Generate the review.** The analysis becomes a written review that runs from a short summary to a list of caveats.

**Step 5: Follow up.** With the review delivered, Claude is told to ask if any metric needs deeper investigation. It also offers to create a dashboard spec for ongoing monitoring, to draft experiment proposals for areas of concern, and to set up a metrics review template for recurring use.